`fine-grained-tool-streaming-2025-05-14` is a beta header to remove when moving from Claude Opus 4.5 or earlier to Claude Fable 5.2; fine-grained streaming is instead turned on for each user-defined tool that needs it. Two other headers leave at the same time, `effort-2025-11-24` and `interleaved-thinking-2025-05-14`. Code on Claude Opus 4.1 or earlier additionally removes `token-efficient-tools-2025-02-19` and `output-128k-2025-02-19`.